`schema_for_output` is part of `rmcp`, the Model Context Protocol (MCP) SDK for Rust, at the path `rmcp::handler::server::tool`. It builds the JSON Schema that a tool advertises for its results. It concerns what a tool returns, whereas `Parameters` in the same SDK handles the arguments that a client sends in.

```rust
use rmcp::handler::server::tool::schema_for_output;
```